**Q: I'm about to start the prompt evaluation part of Claude Academy's Vertex AI course. What kind of prompt does it test, and what counts as a good result there?**

The worked example in "Claude with Google Cloud's Vertex AI" evaluates a prompt that helps users write AWS-specific code. That prompt has to handle three types of output for AWS use cases:

- Python code
- JSON configuration files
- Regular expressions

The key requirement concerns the shape of the reply. When a user asks for help with a task, the result should be clean output in one of those three formats, with no extra explanations, headers or footers. A request for an AWS Lambda function's JSON configuration, for instance, should come back as the JSON alone, without an introductory sentence or a closing note around it.